`platform = "bedrock"` configures the Anthropic Terraform provider (beta) for Claude Managed Agents on Amazon Bedrock. It goes together with `aws_region` and `aws_account_id`, while `organization_id` is left out. With the values in declared variables, the block reads:

```hcl
provider "anthropic" {
  platform       = "bedrock"
  aws_region     = var.aws_region
  aws_account_id = var.aws_account_id
}
```

Only the provider's Amazon Bedrock resource types can be used on this platform.